# Shared infrastructure and tool code in the mcp-builder skill

The mcp-builder skill, published in Anthropic's anthropics/skills GitHub repository, is a set of instructions that Claude loads when it builds an MCP (Model Context Protocol) server. Such a server lets a language model interact with an external service through tools. The second of the skill's four phases, Implementation, separates utilities that the whole server shares from the work done for each tool.

Shared utilities come before the tools. Claude is told to create an API client with authentication, helpers for error handling, response formatting in JSON or Markdown, and pagination support. Several of these topics also appear in the skill's MCP Best Practices guide, which gives guidelines on JSON versus Markdown responses, pagination, and security and error handling standards. The same guide covers naming conventions for servers and tools and the choice of transport between streamable HTTP and stdio.

Each tool then receives schemas for what goes in and what comes out. The input schema is written with Zod in TypeScript or Pydantic in Python. It carries constraints and clear descriptions, with examples placed inside the field descriptions. For output, the skill advises defining an `outputSchema` where possible for structured data and using `structuredContent`, a TypeScript SDK feature, in tool responses. The stated reason is that this helps clients understand and process what a tool returns.

The body of the tool follows four rules. I/O operations use async/await. Errors are handled properly, with actionable messages. Pagination is supported where it applies. When the server uses a modern SDK, the tool returns both text content and structured data.